`artifactsDeviceAccessEnabled` ("Allow artifacts to use devices") is a boolean managed-configuration key in Claude Desktop on 3P (third-party mode), available since version 20.3155.0. It lets artifacts ask each person for camera or microphone access, and in a browser for motion access too. On a device, it covers live artifacts (interactive pages), which can use the camera and microphone. An artifact can save what it captures, or send it to Claude or to other people who have it open.